To let Claude check appointment slots, the developer of a bicycle repair shop's Java chat service moved the database client into a static global, assuming the callable code had no other way to reach it.

That workaround is unnecessary with the beta tool runner in the Claude Java SDK, which runs tools whenever Claude calls them. The function passed to `BetaRunnableTool.of(...)` is a lambda, so it can use objects the application already has, such as a database client, an API wrapper or a `WeatherService` instance created outside it.

```java
// SlotStore is the shop's own class; FindSlot is the input class.
SlotStore slotStore = new SlotStore();

BetaRunnableTool findSlot = BetaRunnableTool.of(
    FindSlot.class,
    input -> BetaToolResultBlockParam.Content.ofString(
        slotStore.openSlots(input.day)));
```

Here `input` holds what Claude sent, parsed into a `FindSlot` instance, while `slotStore` comes from the surrounding application code.